No beta header is involved when a developer switches on desktop control for a model such as `claude-opus-5-6` through the Messages API. A single object in `tools` is sufficient, and it carries only a `type` field, whose value is `computer_toolset_20260801`. That value names the computer use toolset, which exposes 17 member tools (individual actions such as `screenshot` and `zoom`). The header-free setup applies to this toolset, not to the older `computer_20251124` version. The toolset isn't currently available in Claude Managed Agents. In the Python SDK, the argument looks like this:

```python
tools=[{"type": "computer_toolset_20260801"}]
```